# Code review: a TypeScript rewind script for the Claude Agent SDK

The submitted script uses file checkpointing, the Claude Agent SDK feature that restores files an agent changed. Here `opts` contains `enableFileCheckpointing: true`, `permissionMode: "acceptEdits" as const` and `extraArgs: { "replay-user-messages": null }`.

```typescript
const response = query({ prompt: "Add doc comments to utils.ts", options: opts });
for await (const message of response) {
  if (message.type === "user" && message.uuid) checkpointId = message.uuid;
}
```

**Comment 1: the restore point gets overwritten.** The goal is the first user message's UUID, so add `!checkpointId` to the condition.

**Comment 2: no session ID is saved.** Rewinding once the run is over requires resuming the session. Read `message.session_id` when `"session_id" in message`. Python code gets the same value from a `ResultMessage`.

**Comment 3: the loop is unprotected.** A single-shot `query()` throws after it yields an error result. With try/catch the script continues, and in that case both IDs were already captured by the loop. Connection or process failures yield no result message, so check both IDs before rewinding.

Revised version:

```typescript
try {
  for await (const message of response) {
    if (message.type === "user" && message.uuid && !checkpointId) {
      checkpointId = message.uuid;
    }
    if ("session_id" in message) {
      sessionId = message.session_id;
    }
  }
} catch (error) {
  console.error(`Session ended with an error: ${error}`);
}

if (checkpointId && sessionId) {
  const rewindQuery = query({
    prompt: "",
    options: { ...opts, resume: sessionId }
  });
  for await (const msg of rewindQuery) {
    await rewindQuery.rewindFiles(checkpointId);
    break;
  }
}
```

**Comment 4: keep two details in the rewind block.** The empty prompt opens the connection, and spreading `opts` carries `enableFileCheckpointing: true` into the resumed session. `rewindFiles()` is called on `rewindQuery` inside the loop, followed by `break`.